**We've just finished creating our groups in Claude Enterprise. What comes next? My instinct is to flip everything on and let people explore.**

The next step is Access, the second of the five deployment decisions in a Claude Enterprise rollout, and it comes once your groups exist. Access means deciding which groups get which surfaces, and when. A surface is a place where members use Claude, such as Claude chat, Claude Cowork, Claude Code or Claude for Microsoft 365. The aim is for each surface to reach a group at the point your rollout strategy calls for it, rather than switching everything on at once. Before you flip anything, write down the surfaces and the timing for each group.